**How long until a rotated secret is live in Claude Tag, and does it only affect new Slack conversations?**

Expect about a minute. After you update a Bundle credential's secret through the Claude Tag API (beta, Claude Enterprise organizations only), Claude Tag starts using the new value within roughly that time. The change isn't limited to new requests: work that Claude already has in progress moves to the new secret as well.

Because the switch isn't instant, leave the old secret valid at the outside service for a few minutes after the update, and revoke it only then. If a pipeline or secrets manager handles the rotation, build that delay in between the update call and the revocation.